**Q: To save tokens I rewrite old user messages and swap out tools mid-conversation. Can that hurt the reasoning I send back to Claude?**

Yes. In the Messages API, Claude's reasoning comes back as thinking blocks, and you return them in `messages` so that Claude keeps its earlier reasoning. Those returned blocks go through checks called preserved thinking, which determine whether Claude can use them.

Changing the system prompt, the tools or earlier messages can make later thinking blocks invalid, and your edits touch two of those three. The preserved thinking rules define which edits are safe, so compare your rewrites against them. For the blocks themselves, add the whole response to the history and send the thinking blocks unchanged, even the empty ones.